A developer at a science museum wants a Windows program to play a recorded planetarium tour into a Zoom meeting as if it came from a webcam. OpenCV reads her video file without trouble, but she isn't sure what form each picture should take before it goes to the meeting.

The "Send Raw Data (Virtual Camera & Microphone)" guide in the Zoom plugin, part of the anthropics/knowledge-work-plugins repository, covers this for the Zoom Meeting SDK on Windows. It converts each BGR frame (blue, green and red channels) to YUV420, also called I420, before sending it:

```cpp
cv::Mat yuv;
cv::cvtColor(bgrFrame, yuv, cv::COLOR_BGR2YUV_I420);
```

Here `bgrFrame` is the frame she read, and `yuv` receives the converted result. The step matters because the same guide lists sending BGR instead of YUV as the cause of wrong colors in the meeting.